**A code review workflow for the Claude Code GitHub Action**

This `Code Review` workflow uses `anthropics/claude-code-action@v1` to install the `code-review` plugin and run its skill. It fires when a pull request is opened, updated, reopened, or marked ready for review. The job has read access to contents, pull requests and issues, plus `id-token: write`. On public repositories, it runs only for pull requests from branches in the same repository.

```yaml
name: Code Review
on:
  pull_request:
    types: [opened, synchronize, ready_for_review, reopened]
jobs:
  review:
    runs-on: ubuntu-latest
    permissions:
      contents: read
      pull-requests: read
      issues: read
      id-token: write
    steps:
      - uses: actions/checkout@v6
        with:
          fetch-depth: 1
      - uses: anthropics/claude-code-action@v1
        with:
          anthropic_api_key: ${{ secrets.ANTHROPIC_API_KEY }}
          plugin_marketplaces: "https://github.com/anthropics/claude-plugins-official.git"
          plugins: "code-review@claude-plugins-official"
          prompt: "/code-review:code-review --comment ${{ github.repository }}/pull/${{ github.event.pull_request.number }}"
          claude_args: '--allowedTools "mcp__github_inline_comment__create_inline_comment"'
```